The operations lead at a small design agency is tidying up the roles in the agency's Anthropic organization. She has a list of roles that look unused and wants to know which ones her administrators are able to edit or remove.

The documentation for the `anthropic_rbac_roles` data source, part of the public beta Anthropic Terraform provider, answers this through each role's `source` attribute. A `built_in` RBAC (role-based access control) Role is provisioned by Anthropic, and the organization's administrators cannot change or delete it. A `custom` RBAC Role is one that the organization's administrators can change and delete.

Her cleanup list should therefore include only roles marked `custom`. She should confirm that marking directly, because more values of `type` may be added, and a role that is not `built_in` is not necessarily `custom`.